**Create Environment on Google Cloud (Anthropic managed)**

`claude.googleapis.com` hosts the beta Create Environment endpoint on Google Cloud (Anthropic managed). The Google Cloud project and the workspace ID are part of the URL path, under the location `global`, and the path ends in `/invoke/v1/environments`. Authentication is a bearer token printed by `gcloud auth application-default print-access-token`.

```bash
curl https://claude.googleapis.com/v1/projects/$ANTHROPIC_GOOGLE_CLOUD_PROJECT/locations/global/workspaces/$ANTHROPIC_GOOGLE_CLOUD_WORKSPACE_ID/invoke/v1/environments \
    -H 'Content-Type: application/json' \
    -H 'anthropic-version: 2026-10-21' \
    -H 'anthropic-beta: managed-agents-2026-04-01' \
    -H "Authorization: Bearer $(gcloud auth application-default print-access-token)" \
    -d '{"name": "python-data-analysis"}'
```